Is the stock cheap or expensive next to its rivals? A hedge fund trader wants the answer at a glance, without working out the middle of the range herself.

The initiating-coverage skill in the equity-research plugin of Anthropic's financial-services repository marks the Comparable Companies table as critical in Task 5 (Report Assembly). Claude is told to extract it from the model's Comparable Companies tab, covering 5-10 peer companies plus the target company. The columns are Ticker, Market Cap, EV/Revenue (LTM & NTM), EV/EBITDA (LTM & NTM), P/E (NTM), Revenue Growth and EBITDA Margin. EV is enterprise value, LTM means last twelve months and NTM next twelve months. The table also holds statistical summary rows: Maximum, 75th Percentile, Median, 25th Percentile and Minimum. Claude is explicitly instructed to verify that this summary is included.